**Q: Which tools does the MyBills AI plugin expose? Exact names, please.**

The MyBills AI plugin for Claude, titled "MyBiils AI" on its marketplace listing, provides four tools:

- `choose_option`
- `clear_chat`
- `open_agent`
- `send_message`

The plugin checks household bills in India in the chat, covering electricity, water, piped gas, mobile postpaid and broadband, and it shows each bill's amount, due date and the name on it. Nothing is paid inside Claude. When a bill is due, the reply ends with a link that opens the bill on recip.to, where the user pays.